Anyone may use, copy, modify and distribute Pillow 11.3.0 and its documentation at no fee and for any purpose, provided that three terms are met. Advertising or publicity about distributing the software cannot use the name of Secret Labs AB or the author unless specific written permission was obtained beforehand. Every copy has to show the copyright notice, and the supporting documentation has to include that notice together with the permission notice. These terms come from the MIT-CMU License (HPND), whose text Anthropic reproduces in the third-party notices of its GitHub repository anthropics/skills.